An auto parts catalog has a live assistant that identifies components from photos, calls a lookup tool, caches a long system prompt and streams its answers. Now the team wants to run the same requests overnight across the whole warehouse inventory at a lower price, and wonders how much must be rewritten.

Very little must change for Claude's Message Batches API, which processes Messages API requests asynchronously at 50% of standard prices. It supports most Messages API features, including vision, tools and caching, so the photos, the lookup tool and the cached prompt carry over.

A few settings have to come out. A request inside a batch can't set `stream`, `speed`, `fallbacks` or `max_tokens: 0`. It also can't use async tools, meaning the wait tool or a `status` field on a `tool_result`. For this catalog, the developer removes `stream` and checks the request builder for the others.